# The `/research-equity` Command in the LSEG Financial Analytics Plugin

The LSEG Financial Analytics Plugin is a partner-built plugin in Anthropic's `anthropics/financial-services` GitHub repository. It packages LSEG's financial analytics MCP tools into eight workflows, and `/research-equity` is the one that produces an equity research snapshot. The snapshot is meant to be comprehensive, and it brings together four kinds of information: analyst consensus estimates, historical financials, price performance and macroeconomic context. The data comes from LSEG's quantitative analytics, historical pricing and macroeconomic data tools.

The command's argument hint shows what a user can type after its name:

```
<ticker e.g. AAPL> [period e.g. FY2024-FY2026]
```

The first step of the workflow tells Claude to ask the user for three things. A ticker symbol is required, and it should be in IBES ticker format, with AAPL, MSFT and VOD given as examples. The forward period of interest is optional and defaults to the next 2 fiscal years. Claude also asks whether the user has any specific focus areas, such as earnings, revenue or dividends.

For domain knowledge, the command points to the plugin's **equity-research** skill, which covers fundamental analysis and the interpretation of estimates. The command file itself lays out the workflow steps and the output format.

That format is a structured research note. Claude is told to lead with an investment thesis summary of 1-2 sentences and then to give the detailed supporting sections, with tables.